A product manager is puzzled: a sales colleague who was never added to her Claude Design project described one of its mockups in detail. She checked the project's sharing settings and nothing had changed.

One possible explanation is visible in the Claude Compliance API's activity feed. The type `design_project_artifact_published` records that a Claude Design project's content was published as a claude.ai artifact. Publishing this way makes a snapshot of one of the project's files viewable outside the project's sharing settings, so the project's own link and member settings do not tell the whole story. An administrator can look for such events with this request:

```http
GET /v1/compliance/activities?activity_types[]=design_project_artifact_published
```

The similarly named `design_project_published` answers another question. It covers a template or design system becoming discoverable by everyone in its organization.